**Accessing drafted emails, formulas and document text from Claude add-in sessions**

Drafted emails, formulas and document text from sessions in the Claude for Microsoft 365 add-ins (Outlook, Excel, Word and PowerPoint) are accessible to Claude Enterprise organizations, along with the prompts and responses of those sessions. Prompts and responses from Claude Science sessions are accessible as well. The Claude Compliance API supplies this session content, and for both the add-ins and Claude Science the access is a beta offering.